**I still have some credits I bought on my Claude Ultra account. Do they vanish if I upgrade to Team?**

You get the money back for them. When you upgrade in place from Claude Pro, Max, or Ultra to the Team plan, any unused credits you bought directly from Anthropic are refunded. The condition to note is where you bought them: the refund covers credits purchased directly from Anthropic. It comes in addition to the refund for unused subscription time, which is prorated if you also bought the subscription directly from Anthropic.